The built-in browser in Claude Desktop on third-party (3P) lets people direct Claude to do four things on the sites they work in: read pages, click, type, and fill in forms. Anthropic's changelog announced it on Sep 17, 2026, for Cowork and Code sessions. Claude Desktop on third-party (3P) is the desktop app that sends model inference through a provider the organization configures, and an admin has to turn the browser on first.